**The `preserved-thinking-migration` and `migrate` subcommands compared**

`preserved-thinking-migration`, invoked as `/claude-api preserved-thinking-migration`, works on an existing harness: scan, measure, fix, re-measure. It locates the edits that harness makes to already-sent content, confirms them with the Claude API's own response, and repairs them one at a time, proving each fix the same way. It delivers a break profile and the changes. `migrate` is explanatory instead, describing the check and giving the append-only form of each edit. Preserved thinking is the validation of replayed `thinking` blocks on models such as Claude Mythos 5.2 and Opus 5.5.